One worker in the overnight eval of an audiobook chapter summarizer was still busy at breakfast. The app streams its output from the Claude API, and the runner's watchdog resets whenever anything arrives on the connection. Something kept arriving, but no summary ever finished.

A hung streaming connection can emit keepalives indefinitely, and these defeat any timer based on inactivity. The dependable fix is a hard wall-clock ceiling on each case's total time, which ignores whether the stream appears alive. When the ceiling fires, the runner fails the case and records it as a timeout, not as a zero, with a line in the `errors.jsonl` sidecar rather than in `results.jsonl`. The ceiling reclaims the slot and stops further retries, but it can't abort the underlying request, which may keep running in the background.